A farm-equipment dealer gives its parts counter an assistant that runs on Claude Haiku 5.5 through the Messages API. One conversation stays open for the whole shift, collecting every manual excerpt and order, and by midday short answers are costing far more than they did at opening.

The conversation has crossed a pricing line. On Claude Haiku 5.5, once a prompt passes 100,000 tokens, every token of that request costs 5 times as much, output included. Tokens read from or written to the prompt cache count toward the 100,000.

Compaction, which shrinks a long conversation, keeps the prompt under that size. The developer can compact between tasks, such as after each customer leaves. Compaction at a token threshold also works, but its default `trigger` is 150,000, which is past the line. It should be set a little below 100,000 minus the prompt's largest growth between requests.